**Q: Need the kubectl sequence for taking the new release down before redeploying an old self-hosted Claude Managed Agents release.**

Look up the server Deployment's name first:

```bash
server=$(kubectl -n cma-server get deployment -l anthropic.com/role=server -o jsonpath='{.items[*].metadata.name}')
```

The dispatcher, which manages sandboxes, goes down first, followed by the sandbox pods. Repeat this per environment, putting its namespace after `-n`:

```bash
kubectl -n cma scale deployment cma-dispatcher --replicas=0
kubectl -n cma wait --for=delete pod -l anthropic.com/role=dispatcher \
  --field-selector=status.phase=Running --timeout=2m
kubectl -n cma delete pod -l anthropic.com/role=sandbox
```

The servers are stopped after that:

```bash
kubectl -n cma-server scale deployment/$server --replicas=0
kubectl -n cma-server wait --for=delete pod -l anthropic.com/role=server --timeout=90s
```

An empty `$server` means you should check that `kubectl` points to the right cluster.